**Code review: a script that adds workspaces to a telemetry destination on Claude Platform on AWS**

The script under review loops over workspace IDs and calls the beta endpoint Add a Telemetry Destination Workspace, which puts one workspace on the list that governs whose spans a telemetry destination receives.

```bash
for WORKSPACE_ID in $WORKSPACE_IDS; do
  curl https://aws-external-anthropic.$AWS_REGION.api.aws/v1/organizations/telemetry_destinations/$DESTINATION_ID/workspaces/$WORKSPACE_ID \
      -X POST \
      -H 'anthropic-version: 2026-10-21' \
      --aws-sigv4 "aws:amz:$AWS_REGION:aws-external-anthropic" \
      --user "$AWS_ACCESS_KEY_ID:$AWS_SECRET_ACCESS_KEY" \
      -H "x-amz-security-token: $AWS_SESSION_TOKEN" \
      -H "anthropic-workspace-id: $ANTHROPIC_AWS_WORKSPACE_ID"
done
```

**Signing.** This part is correct for Claude Platform on AWS. The request is SigV4-signed for `aws-external-anthropic` in the chosen region, the access key pair goes in `--user`, and the session token travels in `x-amz-security-token`.

**Path values.** `DESTINATION_ID` should hold a destination ID of the form `tdst_...`, and every item in `WORKSPACE_IDS` should have the form `wrkspc_...`. Both path parameters are strings. The workspace being added is the one in the URL. The `anthropic-workspace-id` header is filled from a separate variable, `ANTHROPIC_AWS_WORKSPACE_ID`.

**Archived workspaces.** The input isn't filtered. Please remove archived workspaces that are not on the destination's list yet, because the endpoint can't add them.

**Recording results.** The pull request description proposes logging each entry's `id`. The returned `BetaTelemetryDestinationWorkspace` object has no such field. Log `telemetry_destination_id` and `workspace_id` instead, since that pair identifies the entry.